Anthropic's Gumroad customer case study, published under the Claude Platform label, lists three headline results from the e-commerce company's use of Claude. New features shipped to production increased by 300%. Feature deployment became 4x faster with AI assistance. Engineers also saw a significant reduction in context switching, meaning the need to break off from their work to answer customer support tickets. The model Gumroad chose was Claude 3.5 Sonnet.